Four teams at a software consultancy each publish MCP servers under their own domains. One works from laptops with key files, one lives on Google Cloud, one on Azure, and their lead, Ingrid, worries that each will need different tooling.

One tool covers them. For the official MCP Registry (currently in preview), `mcp-publisher login dns` (proof by TXT record) and `mcp-publisher login http` (proof by a hosted file) both work with four key options:

| Key | How the login refers to it |
| - | - |
| Local Ed25519 key | `--private-key` |
| Local ECDSA P-384 key | `--algorithm ecdsap384` with `--private-key` |
| Google KMS key | subcommand `google-kms` with `--resource` |
| Azure Key Vault key | subcommand `azure-key-vault` with `--vault` and `--key` |

In the standard setup, the Google KMS key is Ed25519 and the Azure Key Vault key is ECDSA P-384. The local Ed25519 path requires OpenSSL 3.0 or later.